**Could I knock out the Enterprise Frontier Safeguards form by myself this afternoon?**

Probably not, because most of the answers sit with other teams: Legal, Finance, cloud admins, Product and Security. Ask them early. Your own contribution to the Enterprise Frontier Safeguards (in beta) application is a government ID and a selfie, needed only if you haven't yet verified your identity in the Verification Portal, Anthropic's site for applying to programs. Security has to name a security contact who is reachable 24/7. On Claude Platform there's an added condition: that contact must be on your company's email domain.